`amr` (how the person signed in to Claude) and `auth_time` (when they last authenticated) are absent from an ID token returned by a refresh in signing in with Claude, a Beta Service. Two more claims are absent with them: `email_verified`, which marks a verified address, and `nonce`, the value that the app sent in its authorization request. Because that last claim is missing, the app must skip the `nonce` check when it validates an ID token from a refresh.